**Covering different SQL patterns with prompt examples**

Questions about a database call for different kinds of SQL, and a small set of prompt examples can show Claude several kinds at once. Finding the oldest employee is a sort with a limit, `ORDER BY age DESC LIMIT 1`. The average pay in Engineering is an aggregate, `AVG(e.salary)`, computed over a join of `employees` and `departments`. Listing the people in HR is a join with the filter `WHERE d.name = 'HR'`. These three patterns make up the example set of `generate_prompt_with_examples`, the Python few-shot prompt builder in the Claude Cookbook's Text to SQL guide, published September 23, 2024.